**I need to leave my desk in the middle of a Claude Code session. Am I stuck until I get back to this computer?**

No, Claude Code sessions aren't tied to a single surface, meaning the place where you run Claude Code, such as the terminal, an IDE, the desktop app, or the web. The feature you want is Remote Control, which lets you step away from your desk and keep working from your phone or from any browser.

Remote Control is the option to choose whenever you want to continue a local session from your phone or another device.